A freelance developer has just added a Python type-checking plugin to Claude Code and is looking for a command to switch it on. He also wonders what Claude will do with the results.

With Pyright LSP, there is nothing to switch on. Once the plugin is installed, its language server, which is Microsoft's Pyright static type checker, activates automatically when the user opens Python files. His next step is simply to open one of his client's Python files.

As for the results, the plugin's Claude marketplace listing says that Claude will use Pyright diagnostics, the problems that the checker reports, for two things: identifying type errors and providing more accurate code suggestions. He can also ask for a check himself with a request such as "what type issues are in my Python code".